A small brewery's developer wants an agent to run Python over fermentation logs on a hosted machine, so that nobody has to maintain a server. Cloud sandboxes in Claude Managed Agents fit this job. The developer creates an environment once, and each session that references it gets a fresh, isolated Linux container.

The feature is in beta, so the requests must carry the beta header `managed-agents-2026-04-01`. No second beta header is listed as required for cloud environments. With a Python SDK `client`, the environment is created through the beta namespace:

```python
environment = client.beta.environments.create(
    name="brew-logs",
    config={
        "type": "cloud",
        "networking": {"type": "limited", "allow_package_managers": True},
    },
)
```

The brewery's setup checklist therefore needs one beta header value for its cloud environment work: `managed-agents-2026-04-01`.